The one-page template of the executive-briefing skill, in Anthropic's claude-agent-sdk-demos repository, defines what its first three headed parts contain. Bottom Line is 2-3 sentences covering what the audience needs to know and what to do about it. Key Findings are bullets, each carrying a data point if one is available. Implications, also bulleted, explain what the findings mean for the company or team, under the line "What this means for [Company/Team]:".